Some tasks, such as polishing a report, benefit from a loop in which the agent iterates and a rubric grades the work. Claude Managed Agents begins that kind of rubric-graded loop when the application sends a particular event to the session at `POST /v1/sessions/{id}/events`. Of the six event types an application can send, the one with this role is `user.define_outcome`.